Adaptive thinking is the thinking mode that Claude Opus 4.6 supports. In this mode the model itself decides how much to think, and the developer steers that decision with the effort parameter. Extended thinking is the other mode, used on earlier Claude models, where thinking is controlled manually through `budget_tokens`. On Claude Opus 4.6, extended thinking is deprecated.